**Q: I have no idea how to put numbers on what matters more to me in a candidate. How does Claude get weights out of someone like me?**

A: It asks a concrete either-or question. The hiring-screener skill in Anthropic's Small Business plugin tells Claude to make the business owner state the trade-off explicitly, because the owner is making it either way. Its sample question is: "If one candidate has five years of commercial rooftop work and no supervisory experience, and another has two years plus three years leading a crew — who do you want in the room?" According to the skill, the answer sets the weights on the scored criteria faster than any abstract discussion would.